# Old habit, new behavior: five surprises in Claude Code 2.1.347

Each entry starts from something a user might expect and gives what Claude Code 2.1.347 (December 14, 2026) did instead.

**"The text after `/remote-control` names my session."** The release turned that text into a message. `/remote-control <message>` switches Remote Control on and sends the message to Claude, and `/remote-control off` switches it off. Naming is done with `/rename`.

**"I fix the `/code-review` findings marked Important first."** That label was removed, since every unlabeled finding is important. Labels were given to findings about security and about your `REVIEW.md`.

**"`ID$1` in my skill gets filled in."** A `$N` placeholder written after one or two capital letters was changed to stay exactly as typed in skills and commands. Write `$ARGUMENTS[1]` in its place.

**"When auto mode blocks something and Claude stops, I get no prompt."** The release added one, shown when Claude stops without the blocked action. For a command in the terminal, press `ctrl+x o` to allow it once or `ctrl+x y` to always allow it.

**"Taking turns with Claude won't make Bazel rebuild."** Claude's `PATH` changed to support a new check that refuses to `rm` your home folder, the whole disk or a top-level system folder. If Bazel 8 or earlier rebuilds as the two of you alternate, put these in its config:

```
--action_env=PATH=<your PATH>
--host_action_env=PATH=<your PATH>
```